Once `client.Messages.Create` has returned a message in the Anthropic C# SDK, the words of Claude's reply are read block by block. The message keeps its output as a collection of blocks in `message.Content`, so the program iterates with `foreach` and writes out `Text` for every block that yields a text block.

```csharp
foreach (var block in message.Content)
{
    if (block.TryPickText(out var textBlock))
    {
        Console.WriteLine(textBlock.Text);
    }
}
```

The method that both tests a block and hands back the text block is `TryPickText`.